The investment-proposal skill in Anthropic's anthropics/financial-services repository opens with a Prospect Context step that tells Claude what to gather. The list covers the prospect's name and household details; their current situation (existing advisor or self-directed, and what prompted the meeting); assets (estimated assets under management, or AUM, account types, and current holdings if shared); goals; risk tolerance (conservative, moderate, aggressive, or a questionnaire score); constraints (ESG preferences, concentrated stock, illiquidity needs); fee sensitivity, meaning what they pay now; and competition, meaning who else they are considering.